`LanguageModelError.rateLimited` is what the beta Claude for Foundation Models Swift package surfaces for two Claude API conditions: rate limit errors (HTTP 429) and overloaded errors (HTTP 529). A sibling case, `.timeout`, covers a request that runs past the configured timeout. Apps commonly catch `.rateLimited` and then use `SystemLanguageModel` for that turn, queue the request, or offer the user a retry.